The `id` of a message in a Claude Compliance API local session transcript (`GET /v1/compliance/apps/sessions/local/{session_id}/messages`) stays the same whether the transcript is read newest first or oldest first. That makes it the deduplication key after `transcript_page_read_limit_exceeded`, the 400 code for a page too large to read. When the client restarts oldest first, any message whose `id` it already stored from the `order=desc` read is a repeat.